While tidying an inherited folder of Claude Code slash commands, a freelance web developer named Caleb finds that the previous author gave nearly every file unrestricted tool access with no explanation. He wants a standard to clean up against.

The plugin-dev plugin's frontmatter reference sets out four best practices for `allowed-tools`, the field that restricts or specifies which tools a command can use. Be as restrictive as possible. For Bash, use command filters, such as `git:*` and not `*`. Specify the field only when it differs from the conversation's permissions, which a command inherits by default. Finally, document why specific tools are needed. Following these, Caleb deletes the field where the inherited permissions already fit, and for a command that reads git history he writes:

```yaml
allowed-tools: Bash(git:*), Read
```